If you'd rather not operate a tool loop yourself, yet need Claude to carry on during a minutes-long build, Anthropic can run the loop: look at async tools in Claude Managed Agents. A developer who already has a loop, or wants to write one, takes the other route and answers slow calls from the application. That route is async tools on the Messages API, offered on select models including Claude Sonnet 5.6.